**Two version values on a Claude Code request**

The date `2023-06-01` on a Claude Code API request is the current API version. A gateway handling Amazon Bedrock-format or Google Cloud's Agent Platform-format traffic will see a second version value inside the request body, and that one is the provider's dialect string rather than a copy of the date. Spelling and location tell them apart: the body field uses an underscore, `anthropic_version`, while the API version travels in the hyphenated request header `anthropic-version`.